**Drawing attention to part of an html-plan mockup**

When a reader must notice one detail of a mockup on an html-plan page, the author adds a numbered marker that reveals a short title and, optionally, one sentence. That marker is `doc-pin`. Its `ref` names an element of the `doc-mock` carrying the matching `data-ref`, an attribute that also lets readers comment on the element.

```html
<doc-pin ref="later" title="New button">Send is unchanged.</doc-pin>
```

Without an element, `at="x%,y%"` positions it. `anchor` takes `tr`, `tl`, `br`, `bl`, `r`, `l` or `c` and should differ between adjacent pins, and `offset="dx,dy"` is available too. Pins only describe; comments go on the mockup itself.